Lucia recruits participants for a hardware company's research team. Her week involves checking whether a recruit is realistic, choosing among outside panel applicants, adding people to studies, leaving notes on participants and occasionally withdrawing an incentive. She asks which tools her AI assistant would have for this work once it is connected to Rally.

The Rally MCP plugin, listed in the Claude marketplace as rally-mcp, includes these recruiting and participant tools:

```
build_recruiting
check_recruiting_feasibility
build_external_panel_audience
decide_external_panel_applicants
create_population
add_people_to_study
append_note_to_participant
cancel_incentive
```

Two of them concern external panels: `build_external_panel_audience` and `decide_external_panel_applicants`. Recruiting is one of the activities the listing says Rally's MCP server is designed to accelerate, alongside synthesis and study planning.